**Q: I came across something called the "Oracle AI Data Platform Workbench Databricks Migrator" while browsing Claude plugins. Is that a third-party project, or does Oracle actually make it? And what is it for?**

Oracle makes it. The Oracle AI Data Platform Workbench Databricks Migrator is a plugin in the Claude plugin marketplace on claude.com, and its listing names Oracle as the maker. The plugin is a natural-language way to operate Oracle's migration tooling: it lets a user drive the Oracle AI Data Platform (AIDP) Databricks Migration Toolkit in ordinary language. That toolkit concerns moving work from Databricks to AIDP, which is where the "Databricks Migrator" part of the plugin's name comes from.